GraphQL access to the Tres Finance API is supplied by an MCP server named tres-finance, which has to be configured and connected to the organization whose ERP rules are being worked on. Alongside that server, a working installation of Claude Code is needed. Those two items are the listed prerequisites for running `tres-erp-rule-suggestions`, the ERP rule mapping skill in the TRES Finance plugin.